**Q: Longtime Claude Code CLI user, just moved to the desktop app. My worktree options, PR link template and verbose view didn't carry over. Expected?**

Yes, for local sessions in Claude Desktop's Code tab, which replaces the terminal interface:

- **Worktrees**: `worktree.baseRef`, `worktree.sparsePaths` and `worktree.symlinkDirectories` aren't used for the worktree that the Code tab creates for a session.
- **Pull request links**: they use the pull request's own URL, not the template in `prUrlTemplate`.
- **View**: each user chooses it under **Transcript view** in the session menu, instead of through `verbose` or `viewMode`.

All of these keys still apply in the terminal, so keep them if you go on using the CLI.